**Q: Any way to see how close I am to my rate limits in Claude Code's bottom bar, plus when they reset?**

A custom status line can show both. The JSON that Claude Code sends to the status line script covers two rate limit windows, one of 5 hours and one of 7 days.

For consumption, read `rate_limits.five_hour.used_percentage` and `rate_limits.seven_day.used_percentage`. Each is the percentage of that limit consumed, from 0 to 100.

For timing, read `rate_limits.five_hour.resets_at` and `rate_limits.seven_day.resets_at`. These are Unix epoch seconds, so convert them to a clock time or a countdown before printing. Claude Code also re-runs the script when a rate limit window in the data it last received reaches its `resets_at` time.